"No silent supplement" is a rule in the subpoena-triage skill of Anthropic's claude-for-legal litigation-legal plugin. It applies when the configured legal research tool (Westlaw, CourtListener, Trellis, Descrybe or a firm platform) returns few or no results for the forum's rule, variant or pinpoint. Claude should then report what was found and stop, and should not fill the gap from web search or model knowledge without asking. The stated reason is that a lawyer decides whether to accept lower-confidence sources.